Admin emails about Claude OpenTelemetry destinations (OTLP endpoints that receive Claude API spans) fall into two groups. One covers delivery trouble: the API disabled a destination, or its deliveries keep failing. The other covers configuration: someone added a destination, or changed where it sends data or what it sends. The organization's admins are the people who can get these messages.